A second-grade teacher has one free Saturday morning and wants to spend it learning to use AI in her work. Before committing, she needs to know where to begin and whether she can finish in the time she has.

In Claude Academy's Claude for K-12 collection, the first item under "Start here" is the course "AI Fluency for pK–12 educators." It contains 10 lessons and 1 quiz and takes about 3 hours, so a morning from nine to noon would roughly cover it. The course helps pK-12 educators build practical AI fluency through the 4D Framework. She opens academy.claude.com/collections/k-12, selects that first course, and plans to work through the ten lessons and the quiz.